Dana, a second-year law student in a housing clinic, has her first eviction client and a stack of case notes. Her professor wants a written analysis of the case, and she doesn't know how to organize it.

The `memo` skill in the legal-clinic plugin (Claude for Law School Clinics), part of Anthropic's GitHub repository anthropics/claude-for-legal, is built for this. It produces a case analysis memo scaffolded in IRAC form, meaning Issue, Rule, Application and Conclusion, with the research gaps flagged. Its description calls the output "the scaffold, not the analysis."

The skill is meant for students who need to scaffold a case analysis memo, write up their analysis, or build an IRAC memo for a case. In the default setup, Dana gets the structure and a list of what to research. She writes the reasoning herself.